**Q: When I ask Claude's Skills to build a report from my figures, should I describe the figures in sentences or paste them raw? I'm watching token usage.**

Paste them as structured data. According to the Claude Cookbook notebook "Claude Skills for financial applications" (October 15, 2025), JSON or CSV is more token-efficient than prose when you supply data to Claude Skills for file generation, such as building a workbook with the Excel Skill (`xlsx`).

You can compare formats on your own data. The notebook's Python helper prints the token counts from each beta Skills response from `claude-sonnet-5-5`:

```python
print(
    f"\nšŸ“Š Token Usage: {response.usage.input_tokens} in, {response.usage.output_tokens} out"
)
```